**Q: I'm new to Claude Cowork. What's a plugin, and why was Jamf interested in them?**

Jamf software engineer Nick Benyo described a plugin as "a bundle of related skills and configurations that ships as a unit." He told Anthropic that Jamf was looking at plugins as a way to put guardrails around how data gets queried, setting the rules through the MCPs they include and the logic in their skills. In his example, a plugin might route to the data warehouse first for anything historical or aggregated, and reach live sources only when a request needs real-time data. Benyo said this keeps API load down and responses fast, and the person using the skill never has to think about where the data came from.